**Running fewer reviews on a newly added repository**

A team that has just added a GitHub repository to Claude Code's Code Review gets the highest number of reviews unless someone changes the timing. To cut the count, an Owner or Claude Ship admin opens Organization settings > Claude Ship on claude.ai and sets when reviews run for that repository. The volume comes from the initial value given to every added repository, which is to review after every push.